A comparison chart for a logistics company's route-explanation feature lines up Claude Sonnet 4.6 and Claude Sonnet 5 with the same setting label on each row. The analyst assumes identical labels make the test fair.

Those labels are levels of the effort parameter, which tunes intelligence against token spend, and the same name does not mean the same capability across these models. As a rough mapping for migration:

- Claude Sonnet 5 at `medium` is comparable in intelligence to Claude Sonnet 4.6 at `high`.
- Claude Sonnet 5 at `high` is comparable to Claude Sonnet 4.6 at `max`.

If the feature ran at `high` on Claude Sonnet 4.6, its rough counterpart is `medium` on Claude Sonnet 5. For the benchmark itself, the analyst should pair runs by observed thinking length rather than by effort name, since the mapping is only approximate.